Before a React Native app joins a Zoom Video SDK session, a backend endpoint that signs JSON Web Tokens (JWTs) should already be implemented. Two other pieces of groundwork accompany it: native prerequisites for Android and iOS, configured from the package docs, and a React Native version and toolchain that are compatible with the SDK wrapper's version. The partner-built Zoom plugin in Anthropic's knowledge-work-plugins repository groups the three under "Platform baseline" in its setup guide.